Both failures in a mining company's config loader print the same message, "collection lookup failed". One entry had its identifier trimmed by a spreadsheet formula to `01VbNcMxZaSdFgHjKlQwErTy`. The other looks complete. The developer wants errors that tell operators what to fix.

The status codes of the Plugins API for Claude Enterprise separate the two cases. A `marketplace_id`, which identifies a collection of plugins, must begin with `marketplace_`. An ID without that prefix returns `400`, so the trimmed entry should be restored to `marketplace_01VbNcMxZaSdFgHjKlQwErTy`.

An ID that has the prefix returns `404` when it does not resolve or when it belongs to another organization. The status is the same in both situations, so the loader's message should mention both. Operators can confirm valid IDs with `GET /v1/organizations/plugin_marketplaces`, which needs an Enterprise Admin API key with the `read:plugins` scope.